**First week preparing for an upgrade**

Tomasz has just joined a bank's systems team and has been asked to help prepare for an nCino release. He does not know which test environments he can use, what the release contains, or whether a glitch he noticed has already been reported.

All of these questions can go to Claude through the nCino MCP, the connector in the Claude marketplace that links Claude to an nCino environment. An administrator can ask which sandbox orgs they can access. They can also search nCino help documentation and known issues, and review release contents and package dependencies.

For Tomasz, that means asking for his sandbox orgs first, then searching known issues for the glitch, then reviewing what the release holds and which packages depend on which. He does each step in conversation with Claude, without clicking through the console.